`client_tool_results` and `server_tool_results` are two blocks under `web_fetch.url_sources` in the Anthropic Terraform provider's `anthropic_beta_agent` resource, which defines a Claude Managed Agents agent. The first covers custom tools and the second covers web_search and web_fetch, and both set whose results contribute URLs that web_fetch may fetch. Each block expresses its setting through the same four optional nested attributes: `all`, `except`, `none` and `only`.

```terraform
url_sources = {
  client_tool_results = { none = {} }
  server_tool_results = { all = {} }
}
```